**The session transcript and the self-hosted Agent Proxy**

The self-hosted Agent Proxy runs in your network, but it doesn't keep a Claude Code session's content away from Anthropic. What Claude reads and what Claude writes during the session reaches Anthropic, for example in the session's transcript. This holds whether or not the session uses the Agent Proxy at all.